The PlanetScale plugin lets a user work with their PlanetScale resources from within Claude Code. It supports browsing organizations, databases, branches and schema, and it can run queries against the user's data. Slow queries are surfaced through PlanetScale Insights. The plugin also retrieves organizational and account information.